**`ValueError` when creating a Bedrock client**

A missing AWS region no longer defaults to `us-east-1` in version 1 of the Anthropic Python SDK. Where `0.x` only logged a warning and carried on, v1 stops with a `ValueError` at construction time, for both `AnthropicBedrock` and `AsyncAnthropicBedrock`. Three fixes work: set the `AWS_REGION` environment variable, put a region in the AWS profile's configuration, or pass it in code. To keep the region that the old fallback chose:

```python
client = AnthropicBedrock(aws_region="us-east-1")
```